Before editing anything, an administrator may want a snapshot of how Claude Code is configured: organization-wide or by group, the order of groups, each group's settings, and the defaults for everyone else. The beta Claude Code Managed Settings API provides it to an Enterprise Admin API key with `read:claude_code_managed_settings`. Changing the mode, order, group settings, or defaults afterward calls for `write:claude_code_managed_settings`. Create the key in the organization being managed, since both scopes act only there.